The first `tool_result` block of an async tool call follows the normal grouping rule for parallel tool use on the Claude API. Async tools are an optional feature for slow custom tools. When Claude requests several tools in one turn, each call's first result block goes back in the same user message as the others. Only the later blocks of a call that is still running are exempt, and they are sent in later messages.